**Q: I assumed an issue's description in Jira's v3 API is an ordinary text string. Is it?**

It is not. In Jira Cloud's v3 REST API, `description` and comment bodies are written in Atlassian Document Format (ADF), which is a JSON tree. As the jira-api skill in Anthropic's claude-tag-plugins repository shows, the root is a `doc` node with `version` 1 and a `content` array. Block nodes such as `paragraph` hold `text` nodes, and formatting goes in a text node's `marks`. A `strong` mark makes text bold, while a `link` mark carries its address in `attrs` as `href`.

```json
{"type": "doc", "version": 1, "content": [
  {"type": "paragraph", "content": [
    {"type": "text", "text": "Plain text "},
    {"type": "text", "text": "bold", "marks": [{"type": "strong"}]},
    {"type": "text", "text": ", see "},
    {"type": "text", "text": "PROJ-99", "marks": [{"type": "link", "attrs": {"href": "https://..."}}]}
  ]}
]}
```